**`CLAUDE_CODE_DISABLE_1M_CONTEXT` and the 1M context message**

`CLAUDE_CODE_DISABLE_1M_CONTEXT` is the Claude Code variable tied to the runtime message `1M context is turned off`. As its name says, the variable concerns disabling 1M context, so it is the setting to check when that message appears. Claude Code's runtime messages apply across the CLI, the Desktop app and cloud sessions, and this link between message and variable is the same on each of them.